Deployment design alone can keep risk detection switched off in self-hosted Claude Managed Agents. One such choice is bringing your own authorization service. The other is configuring the server to serve several tenants or to reject calls with no workspace. If risk detection is missing from the console and you suspect the tenant or workspace setup, search the startup log, where that case is recorded as `risk_detection.serve stays off`.